**Q: Beyond picking what to fix, what reflection does the strategy page of the parameter fixation skill ask of me?**

It asks for answers to four strategic questions and one historical parallel. In the Parameter Fixation Strategy skill, part of Anthropic's bio-research plugin, the strategy page of the 2-page deliverable has you fill in quick prototype (how to test quickly), team strengths (who's good at what), your passion (what energizes you) and competitive advantage (your edge).

The historical parallel is an example, like Illumina, where constraints drove innovation in your field. You describe it in three parts: the constraint that seemed limiting, the innovation people made while working within it, and how the case applies to your own project.